Session deletion in Claude Managed Agents (beta) removes two things: the session's history and the files that the session produced. Save what you need beforehand. Copy the session's events to your own logs with the events API, and download any produced files you want to keep. One state blocks the operation: a session whose status is `running` cannot be deleted.